Applying an API security standard while code is being written is the job of a worked example in Anthropic's AI-native SDLC playbook. Whenever Claude creates or modifies an external-facing endpoint, reviews API code or generates an OpenAPI spec, it is told to require the gateway JWT (no anonymous routes outside `/health`), validate request bodies against the OpenAPI schema and reject unknown fields, emit audit events from state-changing endpoints, and keep `pii`-tagged fields out of logs and error messages. The last instruction is:

```markdown
Run scripts/check-endpoints.sh and include its output in your summary.
```

These instructions form the skill at `.claude/skills/secure-api-review/SKILL.md`.